When a user wants a consistent voice across a multi-segment talking-avatar video, Claude is told not to suggest any TTS + voice-clone + lipsync chain. The approved route is `audio_urls`, the Seedance 2.0 audio reference that locks voice character across segments. This instruction appears in the "What NOT to do" list of the QuickDesign skill's UGC video pipeline, which describes those text-to-speech chains as retired in the skill.